To keep two years of agent history attached after an update, an operator at a language-exchange app was planning to look up database and volume names by hand and paste them into the new configuration.

Self-hosted Claude Managed Agents ships a script for this in Docker Compose upgrades. `keep-names.sh` records those names in `.env` so that the new stack finds the existing data. With the old stack still running, and from its Compose directory (the one holding its `docker-compose.yml`), run:

```bash
releases="<directory>"
tar -xzf "$releases/<archive>.tar.gz" -C "$releases" &&
sh "$releases/<archive>/compose/keep-names.sh" && cp .env compose.config.yaml "$releases/<archive>/compose/"
```

`<directory>` is the full path of the permanent directory holding the new archive, and `<archive>` is its file name without `.tar.gz`. The last command copies both settings files to the new Compose directory. If any command fails, resolve the error before editing the new files.